A program manager at a private firm builds software under contract for a county government. He has heard that Anthropic offers a version of Claude made for agencies, and he assumes his company is shut out because it is not an agency itself.

He may be eligible. Claude for Government, Anthropic's FedRAMP High authorized product, is available to U.S. federal, state, and local government agencies and to qualifying public sector organizations. It is also available to organizations that support government work, and Anthropic names government contractors as an example of that group. The county he serves falls within the stated eligibility too, as a U.S. local government.

Government organizations request access through Anthropic's Contact Sales form, choosing "Government & Public Sector" as their industry, and Anthropic's Sales team can provide more information.